A tools developer is building an index of documents kept in projects. For most entries she needs only descriptive details, and fetching the full body each time would be unnecessary. Occasionally she needs the text itself, and she also has to wire up removal. Her tool talks to Anthropic's Compliance API.

Project documents have three endpoints, each addressed by `document_id`:

```
GET    /v1/compliance/apps/projects/documents/{document_id}
GET    /v1/compliance/apps/projects/documents/{document_id}/metadata
DELETE /v1/compliance/apps/projects/documents/{document_id}
```

The bare `GET` path is Get project document content, which returns detailed information for that specific document. Adding `/metadata` returns the metadata without the content body, the right choice for her index. The `DELETE` request deletes the document for compliance purposes. The layout differs from chat files, where the bare path gives metadata and `/content` gives the bytes; for project documents, the suffix is what leaves the body out.